**Q: Okay, say the triage is done and it looks worth pursuing. What does the ip-legal memo tell us to do next?**

The memo template in the infringement-triage skill of Anthropic's claude-for-legal repository lists four kinds of recommended next steps. One is a formal opinion from counsel, or routing to the IP OC (outside counsel) named in the practice profile. Another is evidence preservation and a hold, if a litigation clock is running. A third is fact development needed before a decision, such as access logs, prosecution history, market studies or survey evidence. Finally, if the posture is to assert, the matter is routed according to `## Enforcement posture` in the practice profile at `~/.claude/plugins/config/claude-for-legal/ip-legal/CLAUDE.md`.